**Decision Guide: Does `zoom-video-sdk-android` Fit, and Where Should You Look?**

*Is the project a native Android app with its own video sessions?* If so, it matches the `zoom-video-sdk-android` skill. This skill belongs to the partner-built Zoom plugin for Claude in Anthropic's `knowledge-work-plugins` repository on GitHub, and its subject is the Zoom Video SDK for Android native apps. Its instruction is direct: "Use this skill when building Android apps with custom real-time video sessions." The file is found at `partner-built/zoom-plugin/skills/video-sdk/android/SKILL.md`.

*Which needs point to this skill?* According to its own description, it applies to custom Android video experiences that involve full UI control, session tokens, raw media options, and event-driven participant state.

*Do you need a quick check or a debugging aid?* Use `RUNBOOK.md`. The skill offers it as its operations resource, a preflight and debugging checklist that it describes as taking 5 minutes.

*Do you need Zoom's own material?* The skill names two external addresses among its key sources:

| Need | Address |
|---|---|
| Docs | https://developers.zoom.us/docs/video-sdk/android/ |
| API reference | https://marketplacefront.zoom.us/sdk/custom/android/index.html |

*Do you need a wider view than Android?* The third key source is `../SKILL.md`, which is the parent directory's skill file. The Android skill labels it the broader guide.